If advisor results in your Claude Messages API responses have no `stop_reason`, the tool definition lacks an output cap. The beta advisor tool, which lets an executor model get guidance from an advisor model, includes that field on plaintext and encrypted results only when the cap is present. The cap is per call, covers the advisor's thinking plus its text, and must be 1024 or more. The parameter is the tool-level `max_tokens`, which Managed Agents does not offer:

```json
{
  "type": "advisor_20260301",
  "name": "advisor",
  "model": "claude-opus-4-8",
  "max_tokens": 1024
}
```